**Q: `auto_raise` is null on most of my spend limit rows but filled in on a few. When is it set, and what's inside?**

In List Effective Spend Limits rows from the Claude API (`GET /v1/organizations/spend_limits/effective`, Claude Enterprise organizations only), `auto_raise` is `null` unless `source` is the member's own per-user limit (type `user`) and that limit has an automatic raise. When set, it holds three fields:

```json
"auto_raise": {
  "expires_at": "2019-12-27T18:11:19.117Z",
  "reverts_to": {"amount": "50000", "type": "amount"},
  "spend_limit_increase_request_id": "spend_limit_increase_request_id"
}
```

`expires_at` is an RFC 3339 datetime; it can be in the past, because the raised amount stays until Anthropic reverts it. `reverts_to` either restores an earlier per-user amount or has type `inherited`. `spend_limit_increase_request_id` (`slir_...`) identifies the increase request whose automatic approval set the limit.